**Which terms cover Claude Science for Pro and Max users**

Someone on a Pro or Max plan who wants to know what governs their use of Claude Science has three places to look. One is the Settings panel, which holds their Claude privacy settings. The others are two Anthropic documents, the Anthropic Privacy Policy and the Consumer Terms of Service. The Commercial Terms of Service are the ones for Team and Enterprise plans.